**Could I set `key_secret` and keep `key_file` as a fallback in case the secret manager is down? We run Claude Managed Agents self-hosted and sign agent tokens.**

No fallback is possible, because the server needs exactly one signing key location among `key_file`, `key_secret`, and `kms_key`.

With `agent_identity.key_file` (`CMA_AGENT_IDENTITY__KEY_FILE`), you give the path of the PEM private key that signs the tokens. With `agent_identity.key_secret` (`CMA_AGENT_IDENTITY__KEY_SECRET`), you give the name of the secret that holds the PEM private key in your secret manager. Write that name without `secret_store.prefix`. For example, if the prefix is `cma/` and the secret is `cma/signing-key`, the value is `signing-key`. When you move from the file to the secret manager, remove `key_file` in the same change.